**Which Zoom immersive layouts call for drawWebView?**

Two of them do, according to the Immersive Experiences guide in the Zoom plugin, a partner-built Claude plugin in Anthropic's knowledge-work-plugins repository. The guide covers custom video layouts made with the Zoom Layers API. Its game show pattern, which has custom positions with animated overlays, uses three key APIs: drawParticipant, drawImage and drawWebView. Its interactive dashboard pattern, which places participants alongside live data panels, uses two: drawParticipant and drawWebView. The dashboard is the only one of the guide's six patterns that does not list drawImage.